**Building an activity feed for a Claude Fable 5.2 agent: which thinking setting isolates the status notes?**

*I've shipped plenty of tool loops. I need a filter I can trust.*

Set thinking `display: "updates"` and send the beta `thinking-display-updates-2026-08-18` with your Claude API request. Claude Fable 5.2, like the other supported models, writes progress updates (short notes between tool calls) as `thinking` blocks. With that setting and beta, the filter is one rule: a `thinking` block that has text is a progress update.

Avoid `display: "summarized"` for this feed. It fills in the update text too, but nothing in the response distinguishes an update from reasoning, so your feed would mix the two. The feature is in beta, and some update blocks can arrive empty; skip those.